Marta runs a small bakery and uses a handful of separate apps for orders, notes and reminders. She already talks to Claude most mornings and wonders whether there is a single add-on that would let it reach many apps at once.

The Claude marketplace has a listing for IFTTT at claude.com/marketplace/plugins/ifttt. Its tagline reads "Connect, control, and automate 1,000+ apps with IFTTT", which describes the kind of broad reach Marta is after. To set it up, she opens that page and selects "Add to Claude", a link that opens in a new tab. The figure of 1,000+ apps is the listing's own claim.